Understanding a single RPG Maker map means knowing where its exits are, which events it holds and what happens in which place. Claude can give that walkthrough with the RPG Maker Helper plugin by oasis-b, which supports MV and MZ projects. Of the plugin's five commands, the one that tours an individual map is `/explain-map`.